After a lockdown change, a meal-planning app's weekly digest job starts failing for paying customers. The developer is puzzled, because each affected customer still shows as **Linked**.

The job is still calling Claude as the operator service account alone. The app uses Linked billing (Claude Platform OAuth, beta) and now has `disable_operator_only_auth` on, so only a customer's own OAuth access token can bill them. A request from the service account by itself that sets `bill_to: "user_profile"` for a linked customer gets `403 user_profile_not_billable`. The customer's status doesn't change, so the logs are the place to watch for this error.

The digest job should send each customer's access token, or the developer can turn the setting off to return to the default. The service account remains useful with the setting on: it can still manage user profiles and send requests that the app's owner pays for.